**Q: New to this. I want Claude to write out everything on my slides, small numbers included, and not just a summary. How should I word it?**

Borrow two instructions from the Claude Cookbook's slide deck narration prompt. The first gives Claude a reason to be complete: some viewers are vision-impaired and won't know a number unless it is narrated. The second sets the level of detail for each page.

```text
Do not leave any details un-narrated as some of your viewers are vision-impaired, so if you don't narrate every number they won't know the number.
```

```text
Use excruciating detail for each page, ensuring you describe every visual element and number present. Show the full response in a single message.
```

Send the prompt as a `text` block after the PDF's `document` block in your Claude API request.